Where the asterisk sits decides whether a domain filter entry for Claude's web tools is accepted. After the domain, in the path, it is allowed, as `example.com/*` and `example.com/*/articles` show. Inside the domain name, as in `ex*.com`, it is not. A request whose `allowed_domains` or `blocked_domains` list holds such a malformed entry fails when it is sent, and the Claude API reports a 400 of type `invalid_request_error`.